Claude in Chrome requires several browser-control permissions to install and use. `debugger` lets Claude control the browser by clicking buttons, typing text, and taking screenshots. `scripting` lets it read text on webpages. `tabs` covers opening, closing, and switching between tabs, while `tabGroups` puts the tabs Claude opens into a separate group with a different color, so you can tell them from your personal browsing. `system.display` tells Claude the screen size so that it clicks in the right places. `webNavigation` lets Claude intervene if it detects that you are on a high-risk website.